A table's row count (`numRows`), its byte count (`numBytes`), its `schema` and its `type` all come back from a single BigQuery REST request. The same response carries `timePartitioning`, `rangePartitioning` and `clustering`, plus `view.query`, `materializedView.query` and `externalDataConfiguration`. When less is needed, `selectedFields` cuts it down. The request is `GET /projects/{p}/datasets/{d}/tables/{t}` (project, dataset, table), which the bigquery plugin's bigquery-api skill in anthropics/claude-tag-plugins documents as the full-metadata endpoint.